**Case study: Claude's roles in scaling Anthropic's test selection service**

Sachin Malhotra's September 2026 account of Anthropic's test selection service, which chooses the tests that run on each code change, shows Claude in four roles.

As an author and reviewer, Claude contributed to the load on continuous integration (CI). Malhotra reported that Claude wrote 80% of the code shipped by Anthropic engineers, who on average shipped 8x as much per quarter as they did from 2021-2025, and that it played a large part in reviewing and approving pull requests.

As a monitor, Claude watched the service's listener, the component that records results from each CI run. Malhotra set up a long-running session in an internal version of Claude Tag, and any time the listener fell more than 50,000 jobs behind, Claude pinged him and picked up their conversation. This went on for months. Claude often pushed for an overhaul, by his account, while the team usually chose another patch.

As an implementer, Claude wrote one of those patches. In February the team realized that correct ordering needed one writer per package rather than a single writer overall, and Claude generated code that split each package's state into a shard with its own worker. That fix held for only 29 days.

As an adviser, Claude shaped the redesign. On its advice, the team gave the service an in-memory data store. Listener workers became stateless and horizontally scalable: any worker can process any result and append it to a journal in the store. A small separate consumer rolls the journal into per-test history every few seconds, so the selector, which picks the tests, can look it up quickly.